While testing captions in a Windows app for a debate club, a student programmer notices that incoming caption messages are not all alike. Some look provisional, some look finished, and some seem to correct earlier text. She needs a way to tell them apart.

According to the Zoom plugin's live transcription guide for the Zoom Video SDK for Windows, in the anthropics/knowledge-work-plugins repository, messages come in three types:

- `ZoomVideoSDKLiveTranscriptionOperationType_N` is an interim result that may change.
- `ZoomVideoSDKLiveTranscriptionOperationType_Complete` is a final result.
- `ZoomVideoSDKLiveTranscriptionOperationType_Update` is an update to a previous result.

The type is read from the message object, an `ILiveTranscriptionMessageInfo`, with `getMessageType()`. The guide's example marks a message as final like this:

```cpp
msg.isFinal = (info->getMessageType() == 
               ZoomVideoSDKLiveTranscriptionOperationType_Complete);
```